All go-to-market teams are named as the users of one product whose plugin appears in the Claude marketplace on claude.com. The plugin's page calls that product an AI Revenue Platform and describes its coverage as end-to-end. The product described this way is Outreach, and the characterization comes from Outreach's own listing, which offers a plugin bringing the platform's knowledge and actions into Claude.